**Choosing display settings for `claude-security --tui`**

The full-screen view of a Claude Security scan adapts to the terminal through a few flags and environment variables. Match your situation to a setting.

**Your background is light.** Add `--light`. Dark colors are the default, and `--dark` selects them explicitly. With neither flag, the view is light only if `COLORFGBG` names a light background.

**You want a set color depth.** `FORCE_COLOR=1` gives 16 colors, `2` gives 256 colors and `3` gives full color, while `NO_COLOR=1` removes color. With 16 colors or none, the view takes the terminal's own colors, and `--light` and `--dark` do nothing.

**You want icons.** Add `--nerd-fonts`, provided the terminal uses a Nerd Font. If boxes or question marks show in their place, remove the flag or set `LC_ALL=C`, which limits the view to ASCII characters.

**You want a calmer screen.** Set `CLAUDE_SECURITY_REDUCED_MOTION=1` for less motion.

**You want the code map next to the panels.** Widen the window to 94 columns or more. The minimum for the view is 30 columns and 8 rows.

**You get only lines of text, with no message.** Output is a pipe or a file, input is one (with `--yes`), or `TERM` is `dumb` or, on Linux, not set. Use no pipe and no redirect, and on Linux run:

```
export TERM=xterm-256color
```

**You see "The full-screen view is off".** Node.js is missing or too old, the plugin's path has a `*`, or the view stopped on an error. The scan continues, but a single `Ctrl+C` now stops it.